**Finding the requests and tools that belong to a work item**

While the Anthropic SDK's environment worker handles a work item it claimed in a self-hosted sandbox, it sends requests and runs tools. Every such request gets an OpenTelemetry span, and every tool run gets a tool span, whose name is a fixed name followed by a space and the tool's name. All of them nest under a single parent for that item, the `anthropic.environment.work` span from the CLI or the Python, TypeScript, or Go SDK.